A brewery's inventory app sends its agent a chat message after failures, hoping this cancels leftover stock counts. It rarely does.

On the primary thread of a Claude Managed Agents session with async tools (beta, header `managed-agents-2026-04-01`), a message ends scripts, which make the agent's tool calls, at only one kind of stop. That stop is an `exhausted` error (a `session.error` with `retry_status` of type `exhausted`) from outside a model request, excluding errors with their own stop type and errors that end scripts outright. After a refusal, `billing_error`, the tool use or compaction limit, or another `exhausted` error from a model request, the message leaves scripts open. At the budget it gets a 400 error. Even at the one stop, the message must come before the thread goes idle, a script waiting only on the developer stays open, and errors arriving as a thread restarts follow other rules. To cancel, interrupt the agent.